**Coding in Linux on a Windows laptop**

Rafael builds embedded tooling in Windows Subsystem for Linux (WSL). When he tries to start a Code session in his WSL distribution, Claude Desktop refuses.

His employer runs Claude Desktop on 3P (third-party) with Amazon Bedrock and in-app AWS sign-in, where users sign in through IAM Identity Center inside the app. This sign-in works in Code sessions in WSL in Claude Desktop 20.10192.0 or later. An earlier version can refuse to start these sessions, so Rafael checks his version first and updates if it is older.

His second check is the drive mount. The app writes short-lived AWS credentials to a credentials file, and Claude Code in the WSL distribution reads that file from the Windows drive. The distribution must mount that drive, as it does by default.